A table of channels indexed only by `slch_` values can lose track of a row, because the Claude Tag API (beta, Claude Enterprise organizations only) gives a Slack channel a different ID after a removal and new setup, or after a replacement. Workspace `slws_` IDs can change through removal too. An integration needs something it can still search with once the stored ID answers `404`. Filtering the API's lists by the IDs that Slack itself assigned finds the current ID, so Slack's own workspace and channel IDs make the right keys.